**Office hours: another provider block, or another configuration?**

*Developer:* I manage Claude API resources with Anthropic's Terraform provider. When is an extra provider block enough?

*Mentor:* Whenever you need an additional identity inside one configuration. Give each extra identity an aliased block, say `alias = "research"`, `organization_id = var.research_organization_id` and `profile = "research"`. A resource selects it with `provider = anthropic.research`.

*Developer:* And a module?

*Mentor:* Modules use the plural argument:

```hcl
module "research" {
  source    = "./modules/research"
  providers = { anthropic = anthropic.research }
}
```

*Developer:* My case is one organization. I have organization resources, like service accounts, next to Managed Agents resources in an existing workspace.

*Mentor:* Two blocks, each holding only the access it needs. An aliased one names your organization-level profile. The default one has no alias and picks up every resource lacking a `provider` line.

*Developer:* Which credential does the default block use on my laptop?

*Mentor:* The active profile, so make that a workspace login with `ant profile activate default`. If you've no profile by that name, `ant auth login --profile default` is the command.

*Developer:* Next quarter Terraform will create the workspace as well. Can the admin block create it and the default block fill it, in one apply?

*Mentor:* No. The provider authenticates before it plans, and the credential determines the workspace. One `terraform apply` can't do both jobs.

*Developer:* So I split it.

*Mentor:* Into two configurations. The first creates the workspace along with a federation rule for it, the rule being what lets a workload exchange its identity token for an access token. The second runs with a credential for that workspace and manages the Managed Agents resources.